**Picked my desktop to run a project thread, got "Claude is out of date on your device". Which version does it want?**

It needs Claude Code v2.1.302 or later. That requirement applies to the computer you picked to run the thread in a Claude Code project (Projects are in public beta). Update Claude Code on that machine, or, if the desktop app is what connects the folder, update the desktop app. When the update is done, ask Claude to run the task again.